**I'm new to writing mods for Claude Code. I'd like a status message that I can update in place, and also a pane that hands an answer back when it closes. Is either one supported?**

Both arrived in Claude Code 2.1.333. For the status message, `$.ui.toast` gained three options: `place`, `key` and `priority`. They let a mod, meaning plugin code that calls Claude Code through `$`, keep one line on the notification bar, replace it and remove it.

For the pane, `$.ui.open` gained `wait`. With it, the call resolves when the pane closes, and it resolves with the `value` that was passed to `$.ui.close`. Your code opens the pane, waits on the call and receives that value.